A meal-kit company wants to move its menu-writing service off Amazon Bedrock and call the Claude API directly, keeping the same model to avoid retesting. The service has been running Claude Sonnet 4.5 through `bedrock-runtime` without trouble, so the developer assumes the model is available everywhere.

It is not. Claude Sonnet 4.5 (`claude-sonnet-4-5-20250929`) was retired on Nov 30, 2026 on the Claude API, Claude Platform on AWS, Claude Models on Google Cloud (Anthropic managed) and Microsoft Foundry. Retired models are no longer available on those platforms. Amazon Bedrock sets its own schedule, and its `bedrock-runtime` still serves Claude Sonnet 4.5, which is why the service kept working.

The developer has to pair the platform move with a model change. On the Claude API the current Sonnet is Claude Sonnet 5.6, with the ID `claude-sonnet-5-6`, and the service needs testing on it before the cutover.